**Which remote sessions never appear in results**

Listing Cowork sessions from Anthropic-managed cloud environments through the Compliance API returns archived, failed and even pending ones, but one group is absent. Neither `GET /v1/compliance/apps/sessions/remote` nor the remote session messages endpoint gives back a session once it has been deleted. Its metadata is missing from the list, and its transcript cannot be fetched from the messages endpoint.